How should a sales dashboard find out that something has happened in Zoom? Lucas, the backend engineer who maintains one, needs Zoom's events delivered to his service and has to choose a way to receive them.

The Zoom plugin for Claude in `anthropics/knowledge-work-plugins` offers two slash workflows for event delivery. `/setup-zoom-webhooks` sets up Zoom webhook subscriptions, signature verification and handlers. `/setup-zoom-websockets` sets up Zoom WebSocket event delivery, and the plugin's README attaches a condition to it: it is for when WebSocket delivery fits better than webhooks.

If Lucas goes with webhooks, the first command covers the subscription, the signature check and the handler. Should WebSockets suit his service better, he runs the second. The skills are at `skills/webhooks/SKILL.md` and `skills/websockets/SKILL.md`.